**Evaluation plan: Claude Sonnet 5.6 or Claude Opus 5.6 for a growing coding assistant**

*Background.* An internal coding assistant on Claude Platform runs on Claude Sonnet 5.6 and mostly fixes bugs. Users now want it to refactor a large codebase.

*Why the question arises.* Both models handle coding and enterprise work, and scope separates them. Sonnet 5.6 combines speed with capability for well-scoped workloads: bug fixes, targeted code generation, data analysis, content creation, visual understanding, and agentic tool use. Opus 5.6 is the suggested starting point for complex agentic work, including large-scale refactoring, autonomous coding agents that run for multiple hours, complex systems engineering, vision-heavy workflows, and computer use.

*Procedure.*

1. Build benchmark tests from the assistant's own refactoring and bug-fix tasks. Most of the care belongs here, since a good evaluation set is the most important part of the process.
2. Feed each model the team's real prompts and data.
3. Compare how the models perform.
4. Weigh performance against cost.

*An alternative to include.* Several Claude models support the effort parameter, which trades intelligence for speed and cost. Adjusting it often works better than changing models. On any candidate that supports it, begin at that model's recommended effort level and let eval results guide changes. Its levels include `xhigh` and `max`.

*Before touching Opus 5.6.* The assistant is existing code, so read the migration guides for the model's breaking changes first. Any organization with a zero data retention (ZDR) arrangement also checks the model's data retention requirements before use. The same two checks apply to Claude Fable 5.2 and Claude Mythos 5.2.